At quarter's end, Samuel, the finance controller of a furniture exporter that employs people through Remote, needs payroll figures in a file he can open in a spreadsheet.

For employers in his position, the Remote.com plugin for Claude offers `remote-reporting`, a skill that creates and downloads reports via tools. It is meant for requests about the reporting library, the report builder, payroll reports, exporting report data and CSV/XLS/XLSX downloads. Samuel's need touches two of these at once, a payroll report and a file download, so he can ask in Claude Code for the report and name CSV, XLS or XLSX as the format. The skill is described as being for employers, which is the side Samuel is on.